**How do I eyeball whether my 10x and Smart-seq2 data actually integrated?**

The sysVI batch-correction reference in the scvi-tools skill (bio-research plugin, anthropics/knowledge-work-plugins) draws three UMAP panels side by side with `sc.pl.umap`. The first colors cells by `system`, the label recording which technology a cell came from. The second colors them by `cell_type`. The third shows expression of a marker gene, which is `CD3D` in the example.

```python
import scanpy as sc
import matplotlib.pyplot as plt

fig, axes = plt.subplots(1, 3, figsize=(15, 4))
sc.pl.umap(adata, color="system", ax=axes[0], show=False, title="By System")
sc.pl.umap(adata, color="cell_type", ax=axes[1], show=False, title="By Cell Type")
sc.pl.umap(adata, color="CD3D", ax=axes[2], show=False, title="CD3D Expression")
plt.tight_layout()
```